**Seeing token use per model, subagents included**

Summing `usage.output_tokens` across result messages in the Claude Agent SDK gives only the main loop's output. An agent that delegates work to subagents needs a different view to see where all its tokens went. The result message carries a per-model breakdown that does count subagents, and it accumulates the way `total_cost_usd` does, as a running total instead of a per-turn figure. TypeScript names it `modelUsage`, and Python names it `model_usage` on `ResultMessage`:

```python
async for message in query(prompt="Summarize this project"):
    if isinstance(message, ResultMessage):
        print(message.model_usage)
```